**The `tool_removal` block**

`BetaRequestToolRemovalBlock`, identified by `type: "tool_removal"`, is a mid-conversation directive in the Claude beta Messages API that withdraws a tool. From the point where the block appears, the model is no longer offered that tool. The block's `tool` field refers by name to a tool or an MCP toolset, which must be one declared in the request's `tools` or one defined earlier in `messages`. An optional `cache_control` field is also accepted.